If a Claude for Government member sees no way to make a design or deck just after an administrator enabled it, restarting Claude Desktop is what brings in the change. An administrator who wants only certain members to have access can turn the feature on for one group instead. Both points concern the **Design** and **Slides** settings, which control beta features that need Claude Desktop 6.6395.0 or newer.